**I assume Claude Fable 5.2 costs more than Claude Mythos 5.1 because the version number is higher. How do they compare?**

Claude Fable 5.2 is the cheaper of the two. Its base price is $8 per million input tokens and $40 per million output tokens, against $10 and $50 for Claude Mythos 5.1. On these headline specifications the models match:

- 1M-token context window
- 128K max output on the synchronous Messages API
- Adaptive thinking (the model decides how much to think), always on
- `high` default effort on the Claude API
- June 2026 reliable knowledge cutoff

Separately, Claude Mythos 5.1 is limited to organizations verified through Anthropic's verification programs.